Having set up a second tunnel for staging, the developer of a museum audio-guide editor copied the production certificate files across to save time. The staging proxy now logs `tls handshake failed`.

On MCP tunnels for Claude Platform (research preview), that message means Anthropic refused the proxy's certificate during inner TLS, the encrypted session from Anthropic to the proxy. Three checks apply:

1. The server certificate has not expired.
2. Its Subject Alternative Name, the field listing the hostnames a certificate covers, matches `*.<tunnel-domain>`.
3. The certificate authority (CA) that signed it is registered with Anthropic for this tunnel.

For copied files, the second and third checks deserve close attention. The name has to match the staging tunnel's own domain, and the CA registration has to exist for the staging tunnel specifically.